A hiking app has Claude compile trail notes into an index that its eval then queries. The developer found that unchanged rebuilds differ by more than any single prompt edit could plausibly gain. Her workaround is to triple the number of repeated test runs against the index she already has.

That spends budget without addressing the problem. Reps, the repeated runs of an eval, all read the same build, so adding them cannot reveal how much builds differ from one another.

When the build spread exceeds a plausible one-edit effect, the `/claude-api hillclimb` workflow offers two remedies. The first is to build K times per variant and compare build-pooled means, the average score across a variant's K builds. The second is to move the lever closer to the score; for her, that could mean tuning the prompt that answers from the index instead of the one that generates it.